Set up the environment first, work through the notebook second, and run the script third: that is the order recommended for the two pieces of the ElevenLabs <> Claude cookbook in Anthropic's claude-cookbooks repository. The interactive tutorial that teaches, step by step, how streaming minimizes latency is the Low Latency Voice Assistant Notebook. The conversational assistant that the cookbook calls production-ready, with continuous microphone input, gapless audio playback and "the lowest possible latency using WebSocket streaming," is the WebSocket Streaming Script.